**I figured that if `e.source` is missing in my mod's `settings.read` hook, Claude Code must be the one reading. Right?**

No. `e.source` is absent whenever the merged settings are read, and both Claude Code and a mod can do that. To identify the reader, check `next.origin`, a property on the `next` handler your hook receives.

When Claude Code reads settings, `next.origin` is `{ plugin: 'engine', tier: 'core' }`. When a mod reads them, `plugin` is the calling mod's name.

```javascript
on('settings.read', async ($, e, next) => {
  $.ui.log('Settings read by ' + next.origin.plugin)
  return next(e)
})
```

The hook runs on Claude Code's own reads only in Claude Code v2.1.304 or later.